How many organizations will the key need to reach? Answer that question first, since access is set when a key is created. If a single organization is enough, a primary owner or organization owner can create the key in claude.ai, where new keys cover just one organization. That one-organization limit applies unless the key is created at admin.claude.com. These rules govern Compliance Access Keys for the Compliance API.